Kofi, a mobile developer, was used to his personal command approvals in Claude Code taking effect right away. To back them up, he added `.claude/settings.local.json` to git. Now those rules wait for him to trust the folder, just like the team's rules.

Tracking the file caused the change. Claude Code requires a workspace trust step, in which the user trusts the folder, before it applies the `allow` rules in the committed `.claude/settings.json`. An `allow` rule lets Claude run something without asking. The local file is treated as the user's own and not the repository's, so its `allow` rules skip that step, but only while git isn't tracking the file. Once it is tracked, the trust step covers it as well.

If Kofi wants his rules applied without the trust step, `.claude/settings.local.json` has to be untracked.